Escalation to Core Maintainers in the Model Context Protocol (MCP) project should happen directly for five kinds of issue: scope disputes (whether a topic falls within the group's charter), authority disputes (whether the group may decide a matter), cross-group conflicts, Code of Conduct or behavioral concerns, and membership or participation disputes. Technical and design disagreements within a group's scope are resolved in the group before Core Maintainers are involved. A working group uses its decision steps of lazy consensus, formal vote and escalation, while an interest group's Facilitator seeks rough consensus.